**Paging backward through Workspace members in the Claude API**

*I'm building an admin table with Previous and Next buttons on top of List Workspace Members. Do I have to cache earlier pages to go back, or does the endpoint support reverse paging?*

Reverse paging is supported through `before_id`. This optional query parameter accepts the ID of an object that acts as a pagination cursor, and when it is present the endpoint returns the page of results immediately before that object.

For your Previous button, send the current response's `first_id` as the cursor:

```
GET /v1/organizations/workspaces/{workspace_id}/members?before_id=<first_id from the current response>
```

The Next button uses the counterpart parameter, `after_id`, which returns the page immediately after the given object.